A bakery owner is in a hurry and asks why he can't get a tax number straight from his transaction register and tidy the books later. The `tax-prep` skill in Anthropic's small-business plugin is written to run in the other order. Its instruction to Claude reads: "Books first, then tax materials."

The skill calls this dependency not optional and gives its reason: "an estimate calculated on unreconciled books is a number the owner will send to the IRS." In practice, Claude is told to run `month-end-prep` first to confirm that the books are closed and reconciled, and only then to run `tax-season-organizer` on the reconciled figures. If items remain open, Claude names them and their effect on the number. The baker may still proceed, in which case they become a stated assumption in the deliverable.